**Question:** Two plugin questions. Must I quit Claude Code every time I change plugins? And my plugin lives in a folder deep inside a bigger repo, so does it need a repository of its own?

**Answer:** No to both, thanks to Claude Code 2.1.69 (March 5, 2026).

For the first, that release added the `/reload-plugins` command, which activates pending plugin changes without a restart:

```
/reload-plugins
```

For the second, it added a plugin source type named `git-subdir`. A source of that type points to a subdirectory within a git repo, so the plugin can stay in its folder inside the larger repository.